The "plan" component of FDE App, a plugin in the Claude marketplace, is for planning what to change in a company. According to the listing, plan ranks pains around the one constraint, drafts a Roadmap and turns approved candidates into Projects. It also sorts each step into one of six categories: remove, code, decision model, LLM, agent or person.